**Q: My understanding is that Anthropic's `/code-review` command is allowed any shell command and reads pull requests by fetching the web page. Correct?**

No on both counts. In the code-review plugin from anthropics/claude-plugins-official, the `allowed-tools` frontmatter of `/code-review` names seven specific `gh` (GitHub CLI) commands through Bash and one MCP tool:

```
allowed-tools: Bash(gh issue view:*), Bash(gh search:*), Bash(gh issue list:*), Bash(gh pr comment:*), Bash(gh pr diff:*), Bash(gh pr view:*), Bash(gh pr list:*), mcp__github_inline_comment__create_inline_comment
```

The MCP tool, `mcp__github_inline_comment__create_inline_comment`, is the one used to post inline comments. As for web access, the command's notes tell Claude to use the gh CLI to interact with GitHub, for example to fetch pull requests and create comments, and they add: "Do not use web fetch."